Offer acceptance rate and time to fill are the last two of five metrics listed in the `recruiting-pipeline` skill of Anthropic's HR plugin (repository anthropics/knowledge-work-plugins). Offer acceptance rate compares offers extended with offers accepted. Time to fill is defined as "Days from req open to offer accepted," where req is short for requisition, so the count ends at the moment of acceptance.